**Memory stores and the platform exception**

Memory stores in Claude Managed Agents (beta) appear at `/mnt/memory/`. Anthropic mounts them in a cloud environment, and in a self-hosted sandbox the worker (the program that you run for bash and file tool calls) downloads and syncs them. Claude Platform on AWS and Claude Models on Google Cloud (Anthropic managed) are exceptions. On these two platforms, only cloud environment sessions can use memory stores, so a switch to a self-hosted sandbox leaves them behind.